**I assume one broad scope covers the whole Zoom Revenue Accelerator API, so I can set it once and call anything. Right?**

That assumption is unsafe. The Revenue Accelerator reference in the partner-built Zoom plugin for Claude notes that scope names, the permission names an app requests, are defined per operation and are frequently granular. Two operations in the same product area may therefore need different scopes. The plugin's endpoint tables give the method, path, summary and operation ID, and they carry no scope column. Its advice is to open the Zoom API Hub page for each operation and check the exact scopes there before implementation. An app that lists conversations and also edits comments should look up both operations separately.